**Will users see duplicated text if I stream with auto-resume?**

*Our chat UI prints Claude's stream live. If the SDK resumes a paused turn behind the scenes, do I need to dedupe?*

You don't. With the Anthropic SDK's auto-resume helper for Resumable Messages (beta), the stream doesn't repeat output from before a pause, and the output of all the requests is returned as one response. The SDK also enables the feature and sends the beta header.

This applies to requests through the beta messages client: `client.beta.messages` in Python and TypeScript, `client.Beta.Messages` in C# and Go, `client.beta().messages()` in Java and Rust, and `$client->beta->messages` in PHP. Though it looks like one response, the API bills each underlying request.